Passages started vanishing from a genealogy service's family-history booklets. The booklet code had long handled cut-off replies by saving Claude's text and sending "Please continue from where you left off." The gaps appeared after a teammate switched on a beta option that lets one turn span several requests.

That option is Resumable Messages on the Claude Messages API, and it changes what a truncated response holds. When a request enables it, the response's `content` leaves out the incomplete block. The home-made pattern for `stop_reason` `max_tokens` (the output limit was reached) builds its running text from `content`, so the omitted block never gets saved and text can be lost. For requests with Resumable Messages enabled, the developer should drop the manual continuation and follow that feature's procedure for resuming a turn. The manual pattern is meant for requests that don't enable the beta.